Ines sells flowers at weekend markets and asked Claude for a home screen panel that reads her orders from Google Sheets. It isn't pulling anything in yet. In Claude for Android, where custom widgets are in beta on Pro, Max, and Ultra, a widget that uses a connected app (also called a connector), Claude, or an outside website waits until the user taps "Allow" in the Claude app. Once Ines taps it, the widget can use what she allowed even while the app is closed.

She would also like content from a second app in the same panel. Each widget can use one connected app, so that calls for a scheduled task, which Claude sets up in the chat and which can combine content from more apps.